**Q: Which tools does the Prophecy DataGPT plugin expose, apart from the databox ones?**

The Claude marketplace listing for Prophecy DataGPT names fourteen tools outside its databox set. Four are analysis tools:

```
prophecy_analysis
prophecy_analysis_sources
prophecy_create_analysis
prophecy_delete_analysis
```

The other ten are:

```
prophecy_ai
prophecy_ai_wait
prophecy_add_connection
prophecy_attach_fabric
prophecy_analyze_excel
prophecy_audit_chart
prophecy_branches
prophecy_create_project
prophecy_create_pipeline
prophecy_create_tables_from_gem
```

The databox set is the group of tools whose names begin with `prophecy_databox`, such as `prophecy_databox_list` and `prophecy_databox_search`. All of the listed tool names share the `prophecy_` prefix.